**When does a plugin get checked?**

Marta has built a plugin that helps her bookkeeping colleagues sort invoices, and she wants it listed publicly. She is planning her week and needs to know whether someone inspects the files once, at the end, or earlier.

Before the Claude plugin directory lists a plugin, its developer portal checks the plugin's files at two points. The first is validation, which Marta starts herself by selecting the **Validate** button in the plugin submission form at claude.ai/directory/manage. It gives her a report before she has submitted anything. The second is a scan, which runs after she submits and which checks the files again and adds a security scan.

Marta should therefore plan for both checks: run **Validate** and fix what it finds first, then submit and look at the scan's results.